Whether Claude can summarize the documents in a project's SharePoint site depends on who is asking. If that person's Microsoft 365 account can open the site, they can make the request, while content beyond the account's reach is beyond Claude's reach too. Changes follow the same rule: Claude changes nothing that the account couldn't change itself. This follows from the design of the Microsoft 365 connector, in which everyone connects their own work or school account and Claude acts as the connected person.